**The lifetime limit keeps counting**

The lifetime limit of a workflow run in Claude Managed Agents (beta) is something the agent can set when it starts the run, a run being one execution of the multi-agent program the agent wrote. Its clock does not stop for a pause, and time spent waiting on your client counts toward it. On reaching the limit, a run ends with an error result, even if it stayed paused:

```json
{"type": "error", "error": {"type": "timeout_error", "message": "..."}}
```